**Why shell commands are still reviewed after Auto mode is turned off**

An administrator who sets `autoModeEnabled` to `false` in Claude Desktop on 3P with Microsoft Foundry may still find sessions asking the inference provider to review shell commands and sub-agents that Claude starts. That is expected in version 19.39161.1 or later. It also happens during scheduled task runs and in chats with advanced file analysis on, and no Claude Desktop setting disables it. The behavior is the review of shell commands that applies to Claude tab sessions in **Manual** mode.